**Headphones and Claude's live translation**

*My earbuds are connected, but Claude's translations come out of the phone speaker. Is something broken?*

Nothing is broken. Live translation uses your phone's own speaker and microphone, even if you have headphones connected. Your earbuds won't play the translations, and their microphone won't pick up your speech; both go through the phone itself.

The feature is set up for two people sharing one phone, so place it between you and the person you're talking with and take turns speaking. This behavior applies to the live translation beta on Pro, Max, and Ultra plans, in Claude for iOS (iPhone only) and Claude for Android.